Sensitivity label blocking is a setting for Claude's Microsoft 365 connector, which lets people ask Claude about their Outlook, SharePoint, OneDrive, and Teams content. It makes the connector refuse certain files and email that carry labels the organization picks. The feature is available on Enterprise plans, with some exceptions. Setup belongs to a Claude Owner or Primary Owner, who goes to **Organization settings > Data and privacy**, connects the organization's Microsoft Entra tenant, and chooses which Microsoft Purview sensitivity labels to block.